**`DiscoverRequest`**

`DiscoverRequest` is the JSON-RPC message that a Model Context Protocol (MCP) client sends, in specification version 2026-07-28, to ask a server for its versions, capabilities and metadata. It has four fields: `jsonrpc` set to `"2.0"`, an `id`, `method` set to `"server/discover"`, and `params` of type `RequestParams`. In this example, `params` holds a `_meta` object with the client's protocol version, identity and capabilities:

```json
{
  "jsonrpc": "2.0",
  "id": "discover-1",
  "method": "server/discover",
  "params": {
    "_meta": {
      "io.modelcontextprotocol/protocolVersion": "2026-07-28",
      "io.modelcontextprotocol/clientInfo": {
        "name": "ExampleClient",
        "version": "1.0.0"
      },
      "io.modelcontextprotocol/clientCapabilities": {}
    }
  }
}
```